**Four mistaken assumptions about effort on the Claude API**

Effort is a request setting, `output_config.effort`, available on the Claude models that expose it. Each assumption below leads to a wrong cost decision or a failed request.

**"Cutting cost means picking a different model."** Effort comes earlier. It raises or lowers thinking and tool-call depth while leaving the model in place, so a sweep across effort levels should precede any model switch. On a model with no effort parameter this step does not apply.

**"If a model lists a level, any request can use it."** Acceptance also depends on the request's `thinking` setting. Certain settings cause the top levels to be rejected with a 400 error. A sweep should contain only the levels that the model accepts alongside the `thinking` value the code actually sends.

**"A level means the same thing on every model."** The token allocation behind a level can shift between models, and the default level differs by model as well. An application that ran at `medium` before a migration should not keep `medium` out of habit. It needs a new sweep that begins at the default of the model it moved to.

**"One sweep settles the question."** The curve of quality against cost is specific to a workload and to a model. Three events call for measuring again: a model migration, a major prompt change and a workload shift. A document-extraction service that starts receiving a new kind of document is an example of the third. Re-measuring depends on the sample requests and the outcome check, so both should be preserved where the earlier report placed them.